A contract reviewer opens a memo from a company lawyer that mixes pricing strategy with advice about a supplier dispute. An outside consultant is copied. Is it protected or not? She cannot say, and she wants to know what the AI tool does with such a document.

The privilege-log-review skill in Anthropic's claude-for-legal repository (litigation-legal plugin) applies a "three-state rule": it never silently decides that a subjective threshold isn't met. On any uncertain call, Claude is told to keep the privilege designation on and add a ⚠️ flag for the attorney. The skill lists the uncertain cases as an unclear dominant purpose, borderline contemplation of litigation, mixed legal and business content, and ambiguous third-party presence.

Her memo raises two of these, the mixed content and the consultant. It stays designated as privileged, carries a ⚠️, and goes to the attorney for the decision.